The manager of a social committee wants Claude to stay out of the committee's Slack room for good and asks an admin to delete the room's connection. Deleting it would not achieve that. In Anthropic's beta Organization API, removing a channel from Claude Tag uses this request:

```
DELETE /v1/organizations/claude_tag/slack_channels/{id}
```

The removal is refused while `enabled` resolves to `true`, so the admin would first set `enabled` to `false` on the channel. But the removal then erases the channel's own `enabled: false` together with the rest of its settings. With nothing stored, the channel inherits again from the levels above it, and the next time Claude is used there, that use can set the channel up anew under a new identifier. Removal is therefore not a way to keep Claude out of a channel.